**Q: I avoid pressing `←` mid-task in Claude Code because it throws away Claude's task list. Am I right to keep avoiding it?**

That concern is out of date for Claude Code v2.1.210 and later. Pressing `←` backgrounds the current session and opens agent view, the research-preview screen that lists your background sessions as rows. Earlier versions dropped Claude's task list at that point. In v2.1.210, backgrounding with `←` began carrying the task list over to the background session.

The same release made the originating session easier to spot in the list: the row you pressed `←` from began keeping a bold, undimmed name after the selection moves to another row. Because agent view is a research preview, its interface and keyboard shortcuts may change.